A junior developer at a design agency, Tomás, is writing a helper function to shut down a finished client's workspace in the agency's Claude organization. His first draft builds a JSON body containing the workspace's ID and posts it, and he can't see where the ID is supposed to be read from.

The Archive Workspace endpoint in the Claude API's beta organization API takes the workspace's identity from the URL. It has exactly one path parameter, `workspace_id`, a string that names the workspace to archive. Tomás should insert it into the path `/v1/organizations/workspaces/{workspace_id}/archive`. Workspace IDs look like `wrkspc_01AbCdEfGhJkLmNpQrStUvWx`, so a finished path reads:

```
POST /v1/organizations/workspaces/wrkspc_01AbCdEfGhJkLmNpQrStUvWx/archive
```

His function therefore needs one string argument for the ID, and he can delete the code that built the body.